Late on Tuesday a deploy script at a meal-kit company stopped the agent server for an update. On Wednesday morning the console marks the overnight session review as **Failed**, and a junior developer is already drafting an incident report.

A simpler step comes first. When the risk detection page of a self-hosted Managed Agents server says "Failed" or "Last check didn't finish", click **Run check**, or wait for the next check. A check fails if the server shuts down while it runs, which fits Tuesday's deploy.

Only a second failure calls for digging: search the server log for `call failed`, and confirm that the inference credential can call `claude-haiku-5-5`. There is one exception. If the tooltip on the **Failed** label says that the server's setup stopped the check, look in the server log for the reason.